**Q: If I add `workspace_id` for my organization-scoped personal key, do I lose the ability to manage organization resources from that provider block?**

No. Some personal keys and service account keys are scoped to the whole organization instead of a single workspace. Without `workspace_id` in the block, the Anthropic Terraform provider handles such a key as an organization-level credential. Once the block sets `workspace_id`, the key acts in that workspace, and it can also manage the organization resources that accept it. The limit is in those last words: this covers only the organization resources that take this kind of key. If the key can't use the named workspace, the provider stops with an error.